`Anthropic.APIError` is the class whose subclasses the Anthropic TypeScript SDK throws in two situations: the SDK cannot connect to the Claude API, or the API answers with an error response in the 4xx or 5xx range. The thrown error exposes `status`, holding the response's status, and `headers`, holding its headers. If no response was received, both properties are `undefined`, so optional chaining suits a header lookup on a caught error `err`:

```typescript
err.headers?.get("retry-after")
```